`migration/cost-log.tsv` is the file to which Claude appends one timestamped line for the survey build step, as directed by `prompts/05-survey-build.md` in Anthropic's Claude Code Migration Kit. If the file is absent, Claude creates it with this header:

```
step\ttimestamp\twall_clock_min\ttokens\tsubagents\tmodel
```

Rows are plain tab-separated values without `key=` prefixes. Real values go in where they are available, and `unknown` goes in where they are not.